An engineering manager at a game studio is weighing a colleague's still-undecided ask for a higher spending cap. Her habit is to message the colleague and request a screenshot of how much has been spent so far, which is out of date by the time it arrives.

The Claude API's beta endpoint Get Spend Limit Increase Request removes that step. As long as the spend limit increase request is `pending`, the response includes a live `spend_summary` for the requester, at the request's period. She fetches it with:

```
GET /v1/organizations/spend_limit_increase_requests/{spend_limit_increase_request_id}
```

The condition matters: the live summary is described for requests in the `pending` state. In the example response, `spend_summary` holds fields including `amount`, `currency`, `period` and `period_to_date_spend`.